**Custom picker rows don't bypass the model allowlist**

An organization that restricts models in Claude Code with an allowlist still has that restriction in force after it adds custom rows to the `/model` picker through `modelPicker`, a setting available in v2.1.242 or later. Allowing one of those models by its specific ID has a side effect to check first: the wildcard entry covering its family becomes narrower. The allowlist in question is the `availableModels` setting.